**Q: job-post-builder, DocuSign step. What's the first thing Claude should do once the site loads?**

Check whether the user is logged in. The `gotchas.md` file for job-post-builder, a skill in Anthropic's small-business plugin (repository anthropics/knowledge-work-plugins), instructs Claude to look for a login screen immediately after navigating to `https://app.docusign.com`. Going straight to uploading the offer letter is the mistake it warns against. When a login prompt does appear, Claude is supposed to pause, ask the user to log in, and wait for the user's confirmation before it continues with the DocuSign steps.